**We're onboarding a new team next week, and I'd love a single `terraform apply` that makes their Claude workspace and fills it with agents. How do I order the resources?**

Ordering won't get you there. Anthropic's Terraform provider authenticates before it plans, and on the Claude API the credential determines which workspace Managed Agents resources belong to. One `terraform apply` therefore can't both create a workspace and manage Managed Agents resources inside it.

Split the work across two configurations. Have the first create the workspace together with a federation rule for it. (A federation rule lets a workload, such as a CI run, exchange its identity token for a short-lived access token.) Then run the second configuration, which holds the Managed Agents resources, with a credential for the workspace that now exists.